# Ask a Platform Engineer: "My Ruby App Sees Last Month's Login"

**The letter.** I keep my macOS dotfiles tidy with `XDG_CONFIG_HOME=~/dotfiles/config`. This morning I ran `ant auth login`, and Anthropic's `ant` CLI works. My app, which uses the Claude API's Ruby SDK, fails with a credential error. Weren't SDKs supposed to share the login?

**The reply.** They normally do. A login saves an OAuth profile, and later `ant` commands and SDK calls find it without extra setup; a bare `Anthropic()` client works, for example. Claude Code and the Claude Agent SDK resolve profiles the same way, unless `CLAUDE_CONFIG_DIR` is set to a directory with its own profile, named `claude-code-` plus eight characters. A script that reads `ANTHROPIC_API_KEY` itself gains nothing from the login.

Your trouble is location. A profile consists of `configs/<profile>.json` (settings) and `credentials/<profile>.json` (tokens) under `$ANTHROPIC_CONFIG_DIR`. On Linux and macOS that defaults to `~/.config/anthropic/`, and on Windows to `%APPDATA%\Anthropic`. With `XDG_CONFIG_HOME` set, `ant` moves to `$XDG_CONFIG_HOME/anthropic`, which for you is `~/dotfiles/config/anthropic`. The Ruby SDK keeps reading `~/.config/anthropic/`, as do the Python, Java and PHP SDKs. It therefore finds either nothing or a profile left from an earlier login, and the miss appears as a 401 or a credential error. Windows has a similar split: the PHP SDK before 1.11.0 reads a different folder from `ant`.

Make both tools agree. Look up the `Config dir` that `ant` reports and export it:

```sh
ant auth status
export ANTHROPIC_CONFIG_DIR="$HOME/dotfiles/config/anthropic"   # the Config dir shown above
```

Start the Ruby app from that shell, and it reads the profile that `ant` wrote.